**Can I stop someone from passing a flag to load their own plugin or MCP config into Claude Code for one session?**

Yes. Set `disableSideloadFlags` in Claude Code's managed settings, the admin-owned settings for your organization:

```json
{
  "disableSideloadFlags": true
}
```

Sideloading here means using a flag to bring in a plugin, an agent, or an MCP config for a single run. With the key set, Claude Code rejects those flags at startup.

The block does not reach skills and agents stored in a home directory or in a repo's `.claude/` folder. Those need a separate managed key, `strictPluginOnlyCustomization`. Which plugins can be installed is governed by a third key, the marketplace allowlist `strictKnownMarketplaces`.